A user trying to add a plugin marketplace from a self-hosted GitHub Enterprise Server instance on claude.ai (Team and Enterprise plans) may sign in from the marketplace dialog and still lack access. A github.com login does not reach GitHub Enterprise Server repositories, and github.com is where the Browse tab's "Connect to GitHub" option signs in. Nothing in that dialog leads to the GitHub Enterprise connect flow, which is offered in the repository picker on claude.ai/code.